An operations lead who administers Claude for a retail chain has a stakeholder review tomorrow and no time to build a spreadsheet. She would rather just ask for what she needs. Analytics chat in Claude Enterprise allows that: admins put usage questions to Claude in plain language, and Claude returns charts.

Anthropic's examples of such questions are "Which teams doubled their Claude usage this month?" and "Where are we getting the most value per seat?" In its announcement of July 2, 2026, Anthropic said analytics chat can now answer a much broader set of questions and produce richer artifacts that admins can dive deeper into. For her review, she types a question such as the one about value per seat, receives the chart, exports it and shares it with the stakeholders.